**Can EFS bucket setup be fully scripted?**

*We run a lot of Claude workspaces, and I automate everything. I assume the Admin API lets me do the entire customer-owned storage setup for S3 without opening the Console once. Correct?*

Nearly. For customer-owned storage in Enterprise Frontier Safeguards (EFS, beta), the Admin API can register your Amazon S3 bucket, check it, and attach it. That suits your case well, since scripted setups and large numbers of workspaces are where the API is useful. Most steps can go through it, with one exception to plan for: the setup file still has to be obtained from the Claude Console. An Organization Admin gets it there from the **Connect storage** dialog, so your runbook needs that manual step.